`sandbox_egress_restricted` is an error code that the Claude API's Delete RBAC Group endpoint can return, and it comes with HTTP status 403. It appears in the response body as the value of `error.details.error_code`. Delete RBAC Group is the beta endpoint `DELETE /v1/organizations/rbac_groups/{rbac_group_id}`, which Claude Enterprise organizations alone can use to remove an RBAC Group.